A law firm's learning system needs a first import of everything staff have done on Claude Academy, Anthropic's site of courses on using Claude. The developer also wants tomorrow's run to pick up where tonight's stops, and is unsure which sort order allows that.

The Admin API lists enrollments, each being one member's record in one course. With the latest Python SDK and an Enterprise Admin API key with the `read:academy` scope in `ANTHROPIC_API_KEY`, the call is:

```python
client = anthropic.Anthropic()

enrollments = client.organization.academy.enrollments.list(
    order_by="updated_at", order="asc", limit=1000
)
```

Sorting by `updated_at` in ascending order puts the enrollment that changed longest ago first. The last one read is then the most recently changed, so the next run can begin there and read only what changed. The firm must be a Claude Enterprise organization without HIPAA readiness enabled.